**Self-hosted runner config mounted from Kubernetes**

Kubernetes-mounted config for the Claude Code self-hosted runner was affected by version 2.1.339 (December 7, 2026). The release made a breaking change to how the runner reads config that is mounted read-only from a ConfigMap or Secret, so review its settings, rules, hooks and `env` before you update. Two further requirements came with it. Hook scripts need this mode:

```yaml
defaultMode: 0755
```

Also, a step that links or copies the config into sessions should add only the files that are absent.